An archived deployment does not appear in a plain call to `GET /v1/deployments`, because this Managed Agents beta endpoint of the Claude API leaves archived deployments out by default. A boolean query parameter that defaults to false controls this behavior. To bring archived deployments into the list, send `include_archived=true`, and drop any `status` filter from that request, since the two parameters cannot be used together.

```
GET /v1/deployments?include_archived=true
```